`max_items` is the single optional argument of `anthropic_beta_rbac_groups`, the data source that returns RBAC (role-based access control) Groups in the public beta Anthropic Terraform provider. Its type is Number, and it sets the maximum number of items to fetch. Leaving `max_items` unset makes the data source fetch all items, and setting it to 0 has the same effect as leaving it out.